A consultancy maintains research agents for several client projects, and the developer in charge has been cramming notes such as "copied from the blog scanner" into each agent's display name. The names are getting long, and he wants a tidier place to record where a definition came from.

The Field monitor quickstart for Claude Managed Agents, a template that writes a weekly what-changed brief from software blogs, records its origin in `metadata`. That field sits in the YAML frontmatter of the markdown agent definition, next to `name`, `description`, `model`, `mcp_servers` and `tools`:

```yaml
name: Field monitor
metadata:
  template: field-monitor
```

The tag is a single key and value, `template: field-monitor`, while `name` stays the short, readable "Field monitor". An agent he derives from this quickstart can keep that `metadata` block, so the file states which template it started from.